A developer is building a helper that maintains static websites. It has to move through folders and run build commands, crunch a traffic spreadsheet, and fix typos in page templates. Her first plan was to design a custom tool for each job.

The Messages API already has three tools that match. The bash tool lets Claude request shell commands, which run in a bash session that keeps its state between commands, useful for a build made of several steps. The code execution tool lets Claude run Python and Bash code in a sandboxed container, which fits the traffic analysis. The text editor tool is an Anthropic-defined tool that lets Claude view, create and edit text files, so it handles the template fixes and new pages.